Readers of a proof should not be left to reverse-engineer its strategy. Markers like "it suffices to show" and "we are reduced to" spare them that work, so the math-olympiad skill in Anthropic's claude-plugins-official GitHub repository treats a page of computation containing none of them as something to fix. Its presentation agent handles this after a proof has been verified correct. The reference file `presentation_prompts.md` names the anti-pattern missing signposts.